# A local guard in Python before sending kept turns to the Claude API

Claude API compaction (beta, header `compact-2026-09-04`) swaps older messages for a summary block. On a model with preserved thinking, such as `claude-opus-5-5`, thinking in the turns kept after that block stays valid only under certain conditions, and several can be tested locally.

```python
def check_split(history, cut, kept):
    last_summarized = history[cut - 1]
    assert kept == history[cut:]
    if kept:
        assert kept[0]["role"] != last_summarized["role"]
        assert kept[0]["role"] != "system"
```

The first assertion covers contiguity. Kept messages have to match the stored history exactly and begin immediately after the last summarized message. A dropped message, an inserted one, or a summarized message sent a second time all fail it.

The role assertions cover merging. When the first kept message shares its role with the last summarized one, or is a mid-conversation `role: "system"` message, the API merges it into that last summarized message. Setting `cut` to the length of the `messages` array of a request already sent avoids the problem, since Claude's reply to that request then opens the kept turns.

A second guard should compare `system` and `tools`. Both must be the same on the requests that produced the kept thinking, on the compaction request and on everything afterward. A tool with `defer_loading: true` that nothing has referenced is exempt.

Local checks help because the failure arrives late. After a broken condition, the API goes on accepting the compaction block, and the kept thinking fails on the first later request that includes it. The compaction request itself can fail too: it runs the prefix check, which compares thinking blocks with the conversation behind them, on whatever thinking it carries. The `prefix_mismatch_behavior` setting decides what follows.